**Deleting a whole Slack workspace's Claude Tag data**

To remove a Slack workspace's Claude Tag data in one step, an Owner disconnects the workspace. Members' account links, scopes, published artifacts, channel routines, memory, sessions and transcripts all go with it, and no other deletion control covers as much. Pull requests, tickets and pages that Claude Tag made in your connected tools survive, so cleaning those up is left to you. On the Team and Enterprise plans that offer Claude Tag, open the Slack page's `General` tab, look under `Connected workspaces` and use `Disconnect`.